**HTTP 400 on every call that includes our screen-control tool. Model is Claude Fable 5.2, platform is Microsoft Foundry, tool is `computer_20251124`. Fix?**

Replace that tool declaration with `computer_toolset_20260801`. `computer_20251124` is the earlier computer use tool, and Claude Fable 5.2 answers a request that declares it with a 400 error. Microsoft Foundry isn't special here: you would get the same error on the Claude API, Claude Platform on AWS, and Google Cloud. Amazon Bedrock is the one platform where Claude Fable 5.2 doesn't return this error for the tool. Moving computer use to the toolset is one of the changes from Claude Fable 5.1 that can break existing code.